# How to retrieve an organization member with curl

This procedure fetches one member of your organization from the Claude API using the Get User endpoint and the curl command-line tool.

**1. Put the user ID in a variable.** The endpoint's path is `/v1/organizations/users/{user_id}`, and `user_id` is a string path parameter: the ID of the User to retrieve. The command below reads it from the shell variable `USER_ID`.

**2. Put the API key in a variable.** The command reads the key from `ANTHROPIC_API_KEY` and sends it in the `Authorization` header as a Bearer token, meaning the header value is the word `Bearer` followed by the key.

**3. Decide on the version header.** Get User accepts `anthropic-version` as a string header. It is optional, and the command here sets it to `2026-10-21`.

**4. Send the request.**

```bash
curl https://api.anthropic.com/v1/organizations/users/$USER_ID \
    -H 'anthropic-version: 2026-10-21' \
    -H "Authorization: Bearer $ANTHROPIC_API_KEY"
```

Notice the quoting. The `Authorization` header sits in double quotes so that the shell substitutes the value of `$ANTHROPIC_API_KEY`. The version header contains no variable, so single quotes are enough. No method flag is needed, because Get User is a GET endpoint and curl sends GET by default.

**5. Read the result.** A successful call answers with status 200 and a JSON description of the member, which the Claude API calls an `OrganizationUser` object.